**Polishing one thing at a time**

Nadia develops a writing tool for a translation agency. An editor loads a long source brochure, then asks Claude for one adjustment after another: a warmer opening, shorter headings, a more formal closing. The brochure itself goes to the Claude API unchanged on every round.

Iterative editing tasks of this kind, where the base content remains constant while specific aspects are refined, are a strong match for prompt caching. The feature saves the preprocessing Claude does on the input (tokenizing, creating embeddings and adding context) instead of discarding it. The first round writes to the cache, and later rounds read from it, giving faster responses and lower cost on the cached portion.

The gain depends on resending the same content. The cache lasts 5 minutes by default, refreshed on each reuse, or optionally 1 hour at a higher cache-write price.